**`available_tools_limit_exceeded`: deferred tools and rendered text**

`available_tools_limit_exceeded` has triggers beyond the caps on tools defined after the first user message. The Claude Messages API, whose `inline-tools-2026-09-15` beta allows defining tools in messages, also returns it as the `error.details.error_code` of a 400 error in two further cases. One is having more than 10,000 deferred tools, meaning tools with `defer_loading: true`, available after any message. The other is rendered tool text that is larger than 4 MB (4,194,304 bytes).